Diego, a hobbyist running a Claude Agent SDK script on his laptop, pointed `CLAUDE_CONFIG_DIR` at a temp directory so that new sessions would leave no transcript behind. His next run stopped with `Not logged in`.

This failure occurs when `CLAUDE_CONFIG_DIR` is a temp directory and the run signs in with a claude.ai login or with an `apiKeyHelper` in the user `settings.json`. There are three ways to authenticate it:

- Put a long-lived token from `claude setup-token` into `CLAUDE_CODE_OAUTH_TOKEN` in `env`. This option is for people who run the agent themselves under their own Claude subscription, which describes Diego.
- Provide an API key as `ANTHROPIC_API_KEY` in `env`.
- Copy the files used for sign-in, such as OAuth credentials or the user `settings.json` containing `apiKeyHelper`, from the usual config directory into the temp directory.

Diego runs `claude setup-token` and adds the token to `env` beside `CLAUDE_CONFIG_DIR`.